**Q: I read that Claude Desktop won't upload `.env` files to SharePoint. So their contents can never end up there through Claude?**

That goes further than the check does. In Claude Desktop 19.9903.0 or later, the local Microsoft 365 connector lets Claude save a device file to SharePoint or OneDrive by passing its path to `sharepoint_upload_file` or `sharepoint_update_file`. On that route, Claude Desktop refuses a file whose name marks it as a credential file, such as `.env`, and any file that a `Read` deny rule covers. The check applies only to saving by path. If Claude has already read some content, it can still put that content into the call.